Paused but deaf to events describes one state of a Claude Managed Agents session. It has reached its spend cap, so it has not ended, but nothing sent as an event will start it again. Resuming takes an update to the session's `budget`: a changed amount (usually higher) or its removal. A client with no plan to make that update should exit its stream loop and consider the session finished. The idle event labels this state `budget_reached` in `stop_reason.type`.